**Q: I need Claude Sonnet 5.6 to call one specific tool. Forcing it with `tool_choice` gives a 400. What's the alternative?**

Forced tool use, meaning `tool_choice` of type `any` or `tool`, returns a 400 on Claude Fable 5.2, Claude Mythos 5.2, Claude Fable 5.1, Claude Mythos 5.1, Claude Opus 5.6, Claude Opus 5.5, Claude Sonnet 5.6 and Claude Sonnet 5.5. On those models, set the choice to automatic and state in the prompt which tool to call:

```json
{ "tool_choice": { "type": "auto" } }
```

Add `strict: true` when the tool's arguments must be valid against its schema. The Claude API's structured outputs feature is the other option on these models.